**Question:** My dashboard shows `anthropic.messages.create` spans stuck open. All of them are streaming calls. Is this an exporter bug?

**Answer:** Check your stream handling before the exporter. With OpenTelemetry tracing in the Anthropic SDK, each request gets a span (a timed record of one operation), and for a streaming request that span stays open until one of two things happens: your code consumes the stream to its end, or your code closes the stream. A span with no end time therefore points to a stream that was abandoned partway, neither finished nor closed. Look for code paths that leave the read loop early, such as an early return or an exception, and close the stream on each of them.